The prompt cache in the Claude API, which lets repeated requests reuse content that was already processed, is extremely sensitive to changes. Altering even a single character in the tools or in the system prompt invalidates the entire cache for that component. Because of this, tool definitions and system prompts need to stay exactly identical between requests for the cache to be read.